Server validation is the rule in the Model Context Protocol (MCP) Streamable HTTP transport, revision 2026-07-28, that keeps HTTP headers consistent with the JSON-RPC body. Clients copy values from the body into headers such as `Mcp-Method` and `Mcp-Name`. Any server that processes the request body MUST reject a request when a header value differs from the corresponding body value. The check closes a potential security hole that opens when network components trust different sources of truth, for example a load balancer that routes by header while the MCP server executes what the body says.